Nothing runs in production at a certain warehouse-robotics company until a second engineer has read it. That rule now applies to storage setup for a retailer that uses the company's Claude-based maintenance assistant, and the reviewer asks what there is to read.

The robotics company offers Enterprise Frontier Safeguards (EFS) to its customers on Claude Platform. Customer bucket setup for such a platform comes with setup files, and the platform can review those files. They are what the second engineer reads before signing off.

Setup is followed by ongoing duties. A bucket gets a daily check, and when it fails, Anthropic usually emails the platform's organization and not the customer. If the retailer holds the bucket, the robotics company tells the retailer so it can fix the failure in its cloud account. The email alone isn't dependable, so the retailer is also asked to check that new objects keep arriving.